**Why a default sampling value still causes a 400 on the Claude API**

Setting a sampling value back to its default does not make a request valid on Claude API version `2026-10-21`; the presence of the field is enough for a 400 error. This applies to `temperature` (whose default is 1.0), `top_p` and `top_k`, in both Messages requests and Message Batch requests. The fix is to delete them. Developers who upgrade an Anthropic SDK or the `ant` CLI to its latest major version will find the three parameters already gone there.